**The "Create the Slack app" link in the Daily brief README**

The "Create the Slack app" link in the Daily brief quickstart's README.md is the file `slack/manifest.yaml`, URL-encoded. After the manifest is edited, the link must be regenerated and pasted in. The one-liner for this sits in the HTML comment above the link, and it uses `echo` and `jq` to print a URL that begins:

```
https://api.slack.com/apps?new_app=1&manifest_yaml=
```